**How should a team respond to a Claude model deprecation?**

*I maintain a support bot on the Claude API and its model was just deprecated. What's the sensible order of work, and do I have to use the successor Anthropic suggests?*

The firm requirement is that all usage leaves the deprecated model before its retirement date, because requests fail once the model is retired. You can move to the recommended replacement that Anthropic names or to another active model.

Start by testing the bot thoroughly on the new model, well ahead of the deadline, so you can measure how it performs on your own tasks. Then update the code as soon as possible. Anthropic's migration guides give specific instructions for the latest Claude models, and the support team can help with migration questions.